The Chat and Cowork unified page sits under Apps in the Enterprise analytics dashboard and shows daily active users of the new unified Claude experience, which combines chat and Cowork. Admins who can view analytics have access to it. The page appears for every organization that is able to turn the experience on, whether or not it's on yet. New activity can take up to two days to show up.